**The customer reports that the setup has run**

Once that confirmation arrives, a passing test is still required before the bucket can be selected for a workspace. An Amazon S3 bucket can be tested at that point, whereas a Google Cloud Storage bucket needs 10 minutes for its grants to take effect. A closed dialog box isn't a problem: use **Finish setup** next to the bucket. The button that checks a customer's Enterprise Frontier Safeguards (EFS) bucket in the Claude Console is **Test setup**.